An instructional technology specialist contributes to Anthropic's anthropics/k12-teacher-skills repository on GitHub and has been asked to speak on the project's behalf at a regional teachers' meetup. He assumes that the community rules stop at the edge of the website and wants to confirm that before the talk.

They do not stop there. The anthropics/k12-teacher-skills Code of Conduct applies to all project spaces, including issues, pull requests, discussions and any other communication channels associated with the project. It also applies when an individual is representing the project in public spaces. Because he will be representing the project at the meetup, he is held to the same standards on stage as in a pull request comment: welcoming and inclusive language, respect for differing viewpoints, and no harassment, insults or personal attacks.